**`version` omitted from a coordinator entry**

`version` (C#, Go: `Version`) on an entry in a coordinator's agent list names which version of that agent the coordinator uses. In Claude Managed Agents on Amazon Bedrock (beta), an entry sent without it moves to the agent's latest version. Because a coordinator update carries the whole list, every entry is exposed to this rule. Change the value for the agent you are updating and keep it as is for the rest.